Nkechi publishes a Claude Code plugin that keeps a small glossary of translation terms. Users complain that their saved entries vanish whenever she ships an update, and she also wants the agent bundled in the plugin to have tighter limits.

Claude Code 2.1.78 (March 17, 2026) addressed both needs. It added the `${CLAUDE_PLUGIN_DATA}` variable for plugin persistent state that survives plugin updates, so Nkechi stores the glossary there. When a user runs `/plugin uninstall`, Claude Code prompts before deleting that data.

In the same release, plugin-shipped agents gained support for three frontmatter fields, the metadata at the top of the agent's file: `effort`, `maxTurns` and `disallowedTools`. She can set these in her agent's frontmatter to control its effort level, its number of turns and the tools it may not use.